A month-end close on a Xero ledger needs three details about the business: its base currency, its country and the date its financial year ends. Currency and country come back from `get_organisation_info`, while the year end comes from `get_organisation_financial_year`. Both names appear in the Xero reconciliation reference of month-end-prep, a skill in Anthropic's Small Business plugin. Since that reference took its tool names from the Xero connector's published surface, it advises checking every one against the connected server ahead of the first live close.